`disabled_reason` is a string field on an organization webhook endpoint in the Claude API (beta). It states why Anthropic disabled the endpoint automatically. The value is an empty string in two cases: when the endpoint is enabled, and when you disabled it yourself. The field is part of each `BetaOrganizationWebhookEndpoint` object that `GET /v1/organizations/webhooks` returns, and that call requires `anthropic-beta: webhooks-2026-10-07`.